During code review at a pet-adoption site, someone asks why the Claude access settings name one long role address when an asterisk would be shorter. The site's profile writer is a Lambda function, and other jobs in the account have nothing to do with Claude.

The long form is the recommended one. In Workload Identity Federation, a federation rule decides which AWS STS tokens map to an Anthropic service account, and it should be as specific as the workload allows. For AWS, that means the exact IAM role ARN:

```json
"subject_prefix": "arn:aws:iam::123456789012:role/profile-writer"
```

The broader form looks like this:

```json
"subject_prefix": "arn:aws:iam::123456789012:role/*"
```

A wildcard lets multiple IAM roles map to the same service account. It belongs in a rule only when that sharing is what the team wants. Here a single role calls the Claude API, so the exact ARN stays.